**Q: Under CVP Specialized Access, can I keep a regular API key just for interactive Claude Code sessions? It isn't used by any automated workload.**

No. Specialized Access in Anthropic's Cyber Verification Program (CVP) does not permit static or long-lived API keys on Anthropic's first-party API and Console. The ban includes interactive access to Claude Console, Claude for Enterprise, Claude Code, and other Anthropic application surfaces.

The general rule covers every deployment platform through which you access the model: all Approved Users and all workloads must authenticate with short-lived credentials issued and managed by that platform's native identity service. The interim allowance for API keys replaced at least every 7 days applies to Defense Access grants until December 15, 2026, not to Specialized Access.